**Q: I set `timeout: 30` on `createSdkMcpServer()` for a 30-second limit and nothing changed. I thought only `MCP_TOOL_TIMEOUT` controlled this anyway?**

The option works, but its unit is milliseconds. In the TypeScript Agent SDK, `timeout` sets the limit for that server's tool calls, and Claude Code applies it to that server in place of `MCP_TOOL_TIMEOUT`. The value must be a whole number of at least 1000. Claude Code ignores other values, which includes your `30`. For 30 seconds, pass `30000`:

```typescript
import { createSdkMcpServer } from "@anthropic-ai/claude-agent-sdk";

const server = createSdkMcpServer({
  name: "reports",
  timeout: 30000,
});
```

Check your installed version too, because the `timeout` option requires TypeScript Agent SDK v0.3.248 or later.